Can a person with no Claude organization log in to an application using their Claude account? They can under two conditions. The request must ask for nothing beyond an identifier for the account, the email address and the name, and the app must not be limited to the developer's organization. This rule belongs to Sign in with Claude, a beta feature of Claude Platform.